A student building a bus timetable panel for a Claude chat sees it stay blank on some runs. His script connects to the host first and only afterwards says what to do with incoming data.

The order is the likely problem. In an MCP app widget using `@modelcontextprotocol/ext-apps`, `app.ontoolresult` is the primary data-in path: it fires when the tool handler's return value is piped to the widget. The messaging reference in Anthropic's `build-mcp-app` skill warns that it must be set before `await app.connect()`, because the result may arrive immediately after connection.

```js
app.ontoolresult = ({ content }) => {
  const data = JSON.parse(content[0].text);
  renderUI(data);
};
await app.connect();
```

The handler reads the first content item's text, parses it as JSON and passes it to the widget's own render function, called `renderUI` in this example.